**Q: My Claude Agent SDK permission callback shows a yes/no dialog for everything, including when Claude is really asking the user a question. How do I split those cases?**

Branch on the tool name. Clarifying questions reach your `canUseTool` callback (`can_use_tool` in Python) under the name `AskUserQuestion`, so route that name to question handling and everything else to your approval prompt. Python:

```python
async def can_use_tool(tool_name: str, input_data: dict, context):
    if tool_name == "AskUserQuestion":
        return await handle_clarifying_questions(input_data)
    return await prompt_for_approval(tool_name, input_data)
```

TypeScript:

```typescript
canUseTool: async (toolName, input) => {
  if (toolName === "AskUserQuestion") {
    return handleClarifyingQuestions(input);
  }
  return promptForApproval(toolName, input);
};
```

The two handlers in each snippet are not SDK functions. You implement them yourself: one collects answers from the user, and the other asks for approval.